Graphs, dashboards and other sophisticated user interfaces need AI results that are consistent and well formatted, according to Designer and Researcher Aranzazu del Castillo Figueruelo, who said, "Reliability and consistency really matter for the Product Team." The designer added, "Anthropic is the only AI that satisfies our requirements." A Claude case study reports that the consistency and quality of Claude's output made such interfaces feasible at del Castillo Figueruelo's company, the meeting intelligence platform tl;dv.